**Is it true the PM for Claude Managed Agents prototypes against API specs before they reach production?**

Yes. Jess Yan, the Claude Managed Agents product manager, says she uses Claude Code to sketch an agent against pre-production versions of the team's API specs and can have a real prototype running end-to-end within an afternoon. Her reasoning is that documents hide problems: "A spec that reads elegantly in a doc can fall apart the first time you try to build against it." In her article "Product development in the agentic era," she contrasts this with the older practice, when API design lived in documents and comment threads, and says her team now builds with what it ships.